A developer of a tabletop campaign builder copies the Python call that follows the main agent, swaps in the ID of the helper agent that invents tavern rumors, and wonders whether that is all it takes.

It takes a different method. The Python SDK for Claude Managed Agents (beta) opens the session-level stream and a session thread stream through separate calls. Both accept `event_deltas=["agent.message"]`, which opts that connection in to live previews of response text.

```python
# Session-level stream: previews the primary thread
with client.beta.sessions.events.stream(
    session.id, event_deltas=["agent.message"]
) as stream:
    ...

# Thread stream: previews one child thread
with client.beta.sessions.threads.events.stream(
    child_thread.id,
    session_id=session.id,
    event_deltas=["agent.message"],
) as stream:
    ...
```

The argument order changes between them. The session call takes the session ID positionally. The thread call takes the thread ID positionally and receives the session ID through the `session_id` keyword.